Farah administers Claude Code for a remote-first startup on a Team plan with no device management. She wants to control which MCP servers, the external tool connections that use the Model Context Protocol, developers may use, and she is hunting for a place to upload a `managed-mcp.json` file in the claude.ai console.

Server-managed settings can't distribute that file. What she can deliver there are the policy keys `allowedMcpServers` and `deniedMcpServers`, added to the configuration under **Organization settings > Claude Code > Managed settings**.

One office machine at the startup already has a `managed-mcp.json` deployed at its system path, left from an earlier setup. Farah shouldn't assume that her new policy turns it off. Claude Code reads that file separately from the managed settings tier, so it still applies when server-managed settings are in effect.